# Decision guide: "rollout switch" messages for Claude Code mods

Several Claude Code messages about mods (the hooks modules that plugins load) mention a rollout switch. They look alike but call for different responses, so match the exact wording first.

**Does the message end in `the rollout switch served off`?**
Anthropic has turned installed mods off remotely. You can meet this wording in two places. The shell command `claude plugin test` prints it after `hooks modules are turned off in this process:`. In a session's debug log, it is a refusal reason that follows `hooks modules are turned off for installed plugins in this process:`.

**Does it say `the rollout switch was saved off by an earlier session`?**
Claude Code used a value that a previous session stored, and that value may be out of date. Refresh it according to where the message appeared:

- If `claude plugin test` printed it, start `claude` once and then rerun the command.
- If it was a refusal inside a session, start Claude Code again.

**Does it begin with `hooks modules a person installed wait for the rollout switch in this process`?**
This one applies to a cloud session, and it means that your mods are still waiting to load. Choose between two actions:

- Normally, send another message in the same session.
- Start a new session instead if the line includes `could not be read`, or if you see `Mods you installed aren't running in this session`.

In the debug log, each session refusal above comes after `hooks module`, the mod's name and `not loaded:`, so searching for `not loaded:` finds it.